Fast mode is priced and gated per model on Claude Platform. With Claude Opus 5.5 it costs $8 / $40 and runs without a beta flag. With Claude Opus 5 it costs $10 / $50, is a research preview on the first-party Claude API, and needs the beta `fast-mode-2026-02-01` in Messages API requests. Claude Opus 5.6 does not have fast mode, unless the Fast Mode docs page lists that model.